**Argo CD setup sync recovery, in order**

Argo CD sync recovery for a Claude Enterprise MCP tunnel that failed at setup has three stages. First, correct the error shown by this command, running setup again if that error's fix requires it:

```bash
kubectl -n mcp-tunnel logs job/mcp-tunnel-setup
```

Second, delete the objects the sync left behind. Third, start a new sync. Should it fail immediately with the first sync's message, sync one more time. An install with another install name uses that name instead of `mcp-tunnel`.